**Tracing a message history through one background compaction**

Follow a tutoring conversation on the Claude API whose application uses background compaction, a beta feature (header `compact-2026-09-04`) that has a summary written while the conversation continues. The summary returns as a compaction block, which takes the place of the messages it covers.

| Moment | History | Compaction request |
| --- | --- | --- |
| Request goes out | messages 1–12 | holds 1–12, count of 12 recorded |
| Student and Claude keep talking | messages 1–16 | still running |
| Response arrives with `stop_reason` `"compaction"` | block, then 13–16 | finished |

**At the first moment,** the application sends the history exactly as it stands and writes down that the request held 12 messages. The count is needed later: the history will be longer by the time the result is used, and the swap has to leave the additions where they are.

**During the wait,** messages 13 to 16 are appended to the full history. The application edits none of the messages already there. It also holds off on any further compaction request until this one is swapped in or has failed.

**On arrival,** the application removes exactly the 12 messages that it sent, counting from the front, and puts the returned message in their position. Messages 13 to 16 follow the block. Removing more than 12 would discard turns that the summary never saw.

**Immediately afterward,** the first request sent after the block's arrival carries the swapped history. This timing keeps valid the thinking that was produced while the summary was being written. For applications that send thinking blocks back on a model with preserved thinking, the conditions for kept thinking must also hold for those turns.